**Why Zoom SDK callbacks fail to fire on Windows**

In 99% of cases where Zoom Windows Meeting SDK callbacks do not fire, the cause is said to be an application that has no Windows message loop. The SDK needs a `PeekMessage()` loop to be present. That figure and diagnosis are given by zoom-meeting-sdk-windows, a skill in the partner-built Zoom plugin within Anthropic's knowledge-work-plugins GitHub repository, which flags the missing loop as the "MOST COMMON ISSUE".